Localizing an online store into twenty languages is slow when one agent handles each language in sequence. The developer imagines a coordinator that splits the catalog, hands pieces to workers and assembles the results, and asks which model should sit at the top.

Claude Fable 5.2 is a good candidate for that role. Early testers reported good results using it as planner and orchestrator for other models. The workers in this design are subagents, which are agents that the main model starts for part of a task. Delegating to them can speed up work that runs well in parallel, and independent translations fit that description.

Cost needs attention before launch. Subagents can account for a large part of what a session costs, so the developer should find out which model the subagents use by default in the harness.